S3 Inventory coverage in an Enterprise Frontier Safeguards (EFS, in beta) customer-owned storage bucket comes in two sets. Daily reports for `slab/` and `media/` are delivered by Amazon S3 under `inventory/`, inside the same bucket. A further pair of reports handles those same prefixes beneath `safeguards-data/` and lands under `safeguards-data/inventory/`. The bucket policy includes permission for Amazon S3 to make these deliveries.